**Q: Who writes MCP's Code of Conduct, and can they change the wording on their own?**

The MCP Governance Working Group drafts, revises, and maintains the Model Context Protocol project's Code of Conduct text, along with the adjacent documentation on reporting and escalation. It cannot change the content alone. A content revision needs two steps in order: first consensus within the Working Group, then approval by the Core Maintainers. If you think a clause should say something different, the proposal has to clear both. This stewardship covers the documents only, because receiving, investigating, and adjudicating individual incident reports is outside the group's purview.